**Surely finding out what our logging really catches means a weeks-long project?**

It can be much shorter. Atomic Red Team is an open-source library of small, safe tests, each mapped to techniques in MITRE ATT&CK, the standard vocabulary of attacker techniques. Anthropic's Zero Trust for AI agents guide describes running a handful of those tests and then checking which ones your existing logging actually detected. It calls this a one-afternoon exercise, and says it produces a concrete coverage map.